**`SetWindowPos` in the Zoom Video SDK Windows grid layout**

`SetWindowPos`, called with the `SWP_NOZORDER` flag, places each video window in the grid built by the Zoom plugin's Windows rendering example. A running `index` starts at 0 and maps to a cell through `row = index / cols` and `col = index % cols`, where `cols` is the number of grid columns. The self video is positioned first, in the top-left cell, and remote videos follow.

```cpp
if (m_selfVideoWindow) {
    int row = index / cols;
    int col = index % cols;
    SetWindowPos(m_selfVideoWindow, NULL,
                 col * cellWidth, row * cellHeight,
                 cellWidth, cellHeight,
                 SWP_NOZORDER);
    index++;
}
```